Priya maintains the checkout service for a small online bookshop, and twice this year a pricing mistake slipped past her teammates and reached customers. She writes most of her code in Claude Code and wants a reviewer that looks at her work there, before anything is released.

One option in the Claude marketplace is Optibot Code Review, a plugin that brings AI-powered code review directly into Claude Code. According to its listing, Optibot catches three kinds of problems before they ship: production-breaking bugs, business logic issues and security vulnerabilities. A wrong discount calculation is a business logic issue, so it falls within what the listing says the plugin looks for.

Priya would request the review in plain language. Typing "review my changes with optibot" in Claude Code asks Claude to have her local changes analyzed.